**Where IAM roles show up in a Bedrock session object**

The IAM role ARN `arn:aws:iam::111122223333:role/ExampleRole` occurs twice in the example response of the Claude API's beta Archive Session endpoint for Managed Agents on Amazon Bedrock, under two different key names. Stored as `arn`, next to the `role_id` `AROAEXAMPLEID` and the type `role_actor`, it belongs to `created_by`. Stored as `role_arn`, with the type `aws_role`, it belongs to `execution_identity`.